A bundle in Claude Tag is a packaged set of instructions, tools, and access scoped to one team's use case, and it can be dropped into a single Slack channel. Bundles were the feature that sold Alex Devkar, Carvana's SVP of Engineering and Analytics, on the product. "Bundles are one of Claude Tag's most valuable capabilities," he said in Anthropic's case study of Carvana. Devkar also valued having Anthropic behind the hosting, authentication and underlying infrastructure.